**Q: Hi! Our team runs Claude Code on lots of laptops and I'd love to see in our telemetry which computer a session came from. I added something to the project's settings and nothing changed. How is this supposed to work?**

The variable you need is `OTEL_RESOURCE_INCLUDE_HOST=1`, available on Claude Code v2.1.326 or later. Location is the likely problem: a value placed only in project or local settings doesn't take effect. Put it under `env` in managed settings or user settings, or export it in the shell you launch `claude` from. In a settings file it looks like this:

```json
{
  "env": {
    "OTEL_RESOURCE_INCLUDE_HOST": "1"
  }
}
```

Running `/status` in a terminal session lists the variables Claude Code ignored.